# The Shape of a Zoom Video SDK App on Android

The partner-built Zoom plugin in Anthropic's knowledge-work-plugins GitHub repository is a Claude plugin for planning, building and debugging Zoom integrations. Its Video SDK skill includes a document titled "Android Architecture Concept", at `partner-built/zoom-plugin/skills/video-sdk/android/concepts/architecture.md`, which describes how the parts of an Android app built on the Zoom Video SDK connect.

The design begins with the Android UI layer, the part of the app that the user sees. The UI layer calls a component labeled "Session ViewModel / Controller". That controller has two outgoing connections: one to the Zoom Video SDK for Android, and one to a Token API.

The Token API connection is the first of three steps in the token path. The controller calls the Token API, the Token API leads to a server-side JWT signer (JWT stands for JSON Web Token), and the signer uses the Video SDK app credentials. The credentials are therefore the last element of the chain, reached only through the signer.

The SDK connection forms a loop. The Zoom Video SDK emits participant and media events, and these events flow back to the Android UI layer. Requests travel from the UI through the controller to the SDK, and information about participants and media returns from the SDK to the UI as events.

In total the Zoom plugin's Android design names seven elements: the UI layer, the session controller, the SDK, the Token API, the JWT signer, the app credentials, and the participant and media events.